Between 70% and 90% of code across Anthropic's teams was being written with assistance from Claude Code, according to Anthropic. The company gave this range on January 29, 2026, as a description of its internal engineering work at that date, when it launched the public beta of contribution metrics for measuring Claude Code's impact on a team.